**Q: I'm embedding a Zoom meeting in a React component. Where do I attach the meeting event listeners, and how do I remove them afterwards?**

The `zoom-meeting-sdk-web-component-view` skill, part of the partner-built Zoom plugin in the anthropics/knowledge-work-plugins repository, subscribes inside a `useEffect` with an empty dependency array. `clientRef` is a ref holding the client from `ZoomMtgEmbedded.createClient()`, and the effect returns early if it is null. The cleanup function calls `off()` with the same handler functions that were passed to `on()`.

```tsx
useEffect(() => {
  if (!clientRef.current) return;
  
  const handleConnectionChange = (payload: any) => {
    if (payload.state === 'Connected') {
      setIsJoined(true);
    } else if (payload.state === 'Closed') {
      setIsJoined(false);
    }
  };

  const handleUserAdded = (payload: any) => {
    console.log('Users joined:', payload);
  };

  clientRef.current.on('connection-change', handleConnectionChange);
  clientRef.current.on('user-added', handleUserAdded);

  return () => {
    clientRef.current?.off('connection-change', handleConnectionChange);
    clientRef.current?.off('user-added', handleUserAdded);
  };
}, []);
```